**Connector names collapse into one label**

A business systems analyst wants a chart of which connected services colleagues use most from Claude in Excel. She groups the telemetry by tool name and gets one tall bar with a generic label instead of one bar per service.

Her query is fine. On spans sent to a custom OpenTelemetry collector (a telemetry endpoint run by a Claude Enterprise organization or a direct-provider deployment), the Claude for M365 add-in normalizes tool names, even in setups that include all span attributes:

| Tool | Recorded name |
| - | - |
| An MCP connector tool | `mcp_tool` |
| Any other name that is not one of the add-in's own tools | `unknown_tool` |

The literal `mcp_tool` replaces the connector-specific name. Grouping by tool name therefore tells her how often MCP connector tools ran in total, but the name alone does not separate one connector from another.